"Why did the royalty report go out half empty?" A music distributor's backend had an agent match thousands of play logs to rights holders, and it exported the report at the first quiet moment.

In Claude Managed Agents (beta), an agent with dynamic workflows can start workflow runs: background executions of a program that coordinates many agents. A `session.status_idle` event does not prove that such work has finished. Completion takes two conditions, in this order:

1. Each run announced by a `workflow_run.created` event has a matching `workflow_run.status_ended`.
2. Afterwards, a `session.status_idle` arrives whose `stop_reason` is `end_turn`, and the backend's own request, such as an interrupt, did not cause it.

The export step should keep a set of open `workflow_run_id` values from the session's event stream. It fires only when that set is empty and a qualifying `end_turn` idle follows.